**How to pilot a grader in the `/claude-api build-eval` workflow**

The `/claude-api build-eval` workflow builds an eval for a Claude-powered app, and it pauses for the app owner's sign-off on the grading method. That approval rests on a pilot, a small graded batch of about five cases. The pilot exists because a rubric that looks reasonable on paper may reward the wrong behavior, which shows up only when grades are read next to outputs.

1. **Grade a handful of cases** with the proposed grader.
2. **Write the results to the baseline directory.** The rows go in `results.jsonl`, and each case gets a trace file. Here `<flow>` stands for the flow being evaluated and `<id>` for the case:

```text
.claude/hillclimb/<flow>/baseline/
    results.jsonl
    traces/<id>_rep0.json
```

3. **Run the report builder on the flow directory.** It produces `report.html`, which is how the owner reviews the pilot. A chat summary does not replace it.
4. **Have the owner read the exchanges.** In the full viewer, the Transcripts tab shows each case's system prompt, every tool call and result, and the model's response, together with the grade and the judge's reasoning. In the lite report, each per-case row links to its trace file, and the owner opens two or three of them.
5. **Ask three questions.** Would you have scored any of these differently? Is something you care about going unmeasured? Is something being penalized that you don't actually mind?
6. **Iterate if needed.** A single case that the owner would have scored differently means the rubric is not ready. Revise it, show a fresh batch, and repeat until the owner's judgment matches the grader's. Then get an explicit yes on the final version.